**Our transcripts contain mid-conversation `role: "system"` reminders. Does that change how I recover when Claude Opus 5.5 returns a 400 refusing a thinking block?**

It does. Claude Opus 5.5 uses preserved thinking, where the Claude API validates replayed `thinking` blocks against the conversation they came from. The usual strip-and-retry removes a trailing run: the rejected block and all thinking after it. When the history holds `role: "system"` messages, as yours does, remove every thinking block instead. The same wider strip applies if two messages with the same role sit next to each other.

Whichever strip you perform, persist the fact that it happened. Later requests in that conversation must send the same stripped history, not the blocks that the API refused.